The "Money" heading in the `RULES.md` of tinyshop, a sample shop service in Anthropic's claude-cookbooks repository, keeps amounts in whole cents and rounds a fraction of a cent half up. Tax is charged once, on the goods after discounts. The refunds on an order never add up to more than was captured for it. A customer uses a coupon at most once, whatever the letter case, and an expired coupon is refused.